**Retrying from another workspace or on an unpermitted model**

A service might receive a Claude refusal in one workspace and send the retry from a second. The fallback credit (beta) token that came with the refusal doesn't redeem there, and the request has to go out from where the refusal came. Depending on what differs, the outcome's `reason` is `wrong_workspace`, `wrong_organization` or `wrong_platform`. Model choice is a separate check. When the chosen model is not allowed as a fallback for this particular refusal, a permitted one must replace it, and the `reason` reads `invalid_target_model`.